Fewer retries, reliable output and a simpler codebase without failover logic or complex error handling are what Anthropic says developers end up with once responses are guaranteed to fit a JSON schema or tool definition. Anthropic credited these results, in November 2025, to structured outputs, a feature of the Claude Developer Platform that can be used with either JSON or tools.